**A Security posture attestation came through the Compliance API with status `completed`. That sounds like a pass, so can I set OCSF `status_id` from it?**

Don't. For an `org_security_control_attestation_updated` activity, `status` must not be mapped to `status_id` or to any value meaning pass or fail. An attestation is what a person has stated about a security control, and it is not the outcome of a check. Recording `completed` as a pass would present that statement as a test result.

In the mapping to the Open Cybersecurity Schema Framework (OCSF) 1.6.0, the value is copied as written to `entity.data.status`:

```json
{
  "entity": {
    "data": { "status": "completed" }
  }
}
```